Before turning on a guard against untested work, a QA lead asks what wording will appear when it fires. She opens the hookify plugin's example rule `require-tests-run` in Anthropic's claude-plugins-official repository. In hookify, the markdown text beneath a rule's YAML settings is the message shown on a match, and this rule's message opens as follows:

```markdown
**Tests not detected in transcript!**

Before stopping, please run tests to verify your changes work correctly.

Look for test commands like:
- `npm test`
- `pytest`
- `cargo test`
```

The bold first line states the problem. The next line asks for tests to be run before stopping and gives the reason, which is to verify that the changes work correctly. The list names `npm test`, `pytest` and `cargo test`, the same three commands in the rule's pattern. A closing note says the rule blocks stopping if no test commands appear in the transcript.